**Whenever I star something from my manager or a customer, I'd love a heads-up. Does the email-agent demo have a hook for starring?**

It does. The email-agent demo in anthropics/claude-agent-sdk-demos defines the `email_starred` event, which fires when an email is starred. A listener is a TypeScript file exporting a `config` and a `handler`, and for this event the handler gets an `Email` object and a `ListenerContext`.

The example listener `starred_follow_up` is close to what you describe:

```typescript
export async function handler(email: Email, context: ListenerContext): Promise<void> {
  const from = email.from.toLowerCase();
  if (!from.includes("boss") && !from.includes("client")) return;

  await context.notify(`Starred important email from ${email.from}`, { priority: "high" });
}
```

It lowercases the sender, stops unless that string contains "boss" or "client", and otherwise raises a high-priority notification. Its config sets `event: "email_starred"`.